After its family law supervisor retires, a clinic stops accepting custody and divorce matters. The remaining director asks Claude to remove that area altogether, then wonders what will happen to the old case records.

The customize skill in the legal-clinic plugin, from Anthropic's anthropics/claude-for-legal repository, tells Claude never to delete a section of the clinic profile. When a user running `/legal-clinic:customize` wants to "drop" a practice area, Claude offers to mark it `[Archived]` instead and explains what that does. Archiving keeps the case history accessible, but it hides the template from `/client-intake` routing, so intake no longer sends matters through it.

For the director, the family template drops out of intake while the earlier family cases can still be looked up.